Two recruiters sitting side by side open the approval menu for the same connected tool in Claude. One can pick "Always allow," and the other can't find that choice at all. Both work in a Claude Enterprise organization with their role set to "Custom."

Each member has an effective ceiling per tool, which is the stricter of their highest role grant and the organization-wide tool policy. That ceiling limits the personal per-tool approval menu:

- A ceiling of "Always allow" offers "Always allow," "Needs approval," "Blocked," and "Always ask" if that option is available.
- A ceiling of "Always ask" offers only "Needs approval" and "Blocked."
- A ceiling of "Blocked" grays the tool out.

The second recruiter's ceiling is "Always ask." She can't lift it in her own settings. Since her colleague has the full menu, the organization policy allows it, and her role grant is what needs changing.